**SEP-3392 on extension data from peers**

SEP-3392 (Extension Lifecycle, created 2026-09-25) says that implementers of Model Context Protocol extensions SHOULD treat extension data received from a peer as untrusted. The guidance covers all stages of the maturity lifecycle, so it applies to Experimental, Beta and Stable extensions alike. It is carried over from SEP-2133, the earlier proposal on extensions whose lifecycle SEP-3392 updates, which already requires it.